A website-builder agent launches a preview server with a trailing `&` and finishes its turn. The developer expects the session status to reflect whether the preview is up. Instead the session goes idle with the preview still alive, the stop button doesn't kill it, and later it dies unprompted.

All three are possible for `bash` in a Claude Managed Agents cloud environment with async tools. A process that a call leaves in the background doesn't keep the session `running`. It can outlive an interrupt, so a `user.interrupt` isn't a dependable way to shut it down. It can also stop when the sandbox gets no calls for a few minutes.

Session status therefore says nothing about the preview server. Have the agent check for the process before using it, restart it when it's gone, and end it explicitly when it's no longer wanted.